A bioinformatics lead reviewing a teammate's converter wants to know which structural errors an automated check looks for in Allotrope Simple Model (ASM) files. The instrument-data-to-allotrope skill in the bio-research plugin (anthropics/knowledge-work-plugins) includes the `validate_asm.py` validator, which checks for five nesting problems:

- Fields incorrectly flattened onto measurements instead of being nested.
- A missing `sample document` wrapper, which holds what was measured.
- A missing `device control aggregate document` wrapper, which holds how the instrument operated.
- A missing `custom information document` for vendor fields that don't map to ASM.
- Liquid handler data with separate transfer types instead of paired records, since one measurement should cover both aspirate and dispense.

He can run it on the teammate's output with this command:

```bash
python scripts/validate_asm.py output.json --reference known_good.json
```